Adding a new API capability to a service on Claude Platform on AWS is a reason to review its permissions, since every capability has required actions that the service's policy must grant. The developer looks up the action names and resource ARNs for that capability and can compare the policy with the published examples. That material is the IAM actions reference for Claude Platform on AWS, found at `https://platform.claude.com/docs/en/api/claude-platform-on-aws-iam-actions.md`.